Compare both the tunnel ID and the connect token with the tunnel's page in claude.ai when an MCP tunnel install in Claude Enterprise seems paired with the wrong tunnel. A differing ID needs correcting, and a token issued for a different tunnel needs replacing. You'll find the displaced token listed on the other tunnel's page, where it should stay unrevoked if any install still uses it. Either mismatch makes the tunnel client log `invalid credential`.